**Worked example: from a planning chat to Notion**

Suppose a product manager has added the Notion connector from the Claude marketplace and has just finished drafting a feature spec in a chat with Claude. Two features described in the connector's listing apply to what happens next.

*Step 1: save the spec.* The listing says the connector turns chats into docs, saving research, plans, specs, and notes as pages that a team can review and edit. The manager asks for the spec to be saved as a Notion page. The tools named for creating and changing pages are `notion-create-pages`, `notion-update-page`, and `notion-duplicate-page`.

*Step 2: handle review.* Teammates now review and edit the page in Notion. For comments, the connector has two tools, `notion-get-comments` and `notion-create-comment`.

*Step 3: track the work.* According to the listing, the connector keeps projects moving by creating tasks, updating statuses, and adding notes to databases directly from chat. The manager asks for a task for each part of the spec, later marks one of them with a new status, and adds a note to the project database without leaving the conversation.

*Step 4: work with the database itself.* Six tools are named for databases, data sources, and views: `notion-create-database`, `notion-query-data-sources`, `notion-query-multiple-data-sources`, `notion-update-data-source`, `notion-create-view`, and `notion-update-view`. If the spec came out of a team meeting, a further tool, `notion-query-meeting-notes`, is named for querying meeting notes.